Among the tips in the `/process-doc` skill of Anthropic's Operations plugin is "Name the people". The skill, which documents a business process as a standard operating procedure (SOP), advises users to name the people involved in the process. Its reasoning is that even if roles change, knowing who does what today helps get the process right.